**Q: Most of our engineers live in Claude Code. Does enabling connector permissions on our Enterprise plan affect them, or is it unrelated?**

It can affect them. Connector permissions control which connectors and tools each custom role can use, and enabling them also applies your organization-wide tool policy to Claude Code. That change reaches all members. It works in one direction only: tool access in Claude Code can become narrower, never wider. Since Claude Code is widely deployed in your organization, review the organization-wide tool policy under Organization settings > Connectors before connector permissions are enabled, so that you know which restrictions your engineers will pick up.